**`discover_workload_path`**

`discover_workload_path = true` is a setting in the SPIRE Agent's unix workload attestor configuration, and the `unix:path` selector requires it. Selectors are the runtime properties that a SPIRE registration entry maps to a SPIFFE ID. Workloads outside Kubernetes that call the Claude API through Workload Identity Federation are registered with host-level selectors: `unix:uid:1000` is a typical one, and `unix:path` is available once the agent has this setting turned on.